After upgrading a dependency, Devon finds that the Python script that tidies his lab's data folders no longer works. It was written against an early Anthropic SDK release and builds its configuration object with a class name that the newer package has replaced.

The cause is a breaking change in version 0.1.0 of the Claude Agent SDK for Python, previously called the Claude Code SDK. That release renamed the options type `ClaudeCodeOptions` to `ClaudeAgentOptions` to match the new branding, and it required updating all imports and type references. Devon changes the import, the constructor call and every type annotation that mentions the old name:

```python
# Before
from claude_agent_sdk import query, ClaudeCodeOptions
options = ClaudeCodeOptions(...)

# After
from claude_agent_sdk import query, ClaudeAgentOptions
options = ClaudeAgentOptions(...)
```